**Why a merge leaves no pull request link on the row**

A Claude Code background session can merge a pull request and still gain no new link on its row in agent view (`claude agents`, research preview). The cause is how linking works for this kind of command: Claude Code reads the captured output of `gh` and links whichever pull request it names. Editing, commenting, closing, and marking ready are linked this way. Output that mentions no pull request yields nothing to link, which typically happens with `gh pr merge`, whose result is printed only to an interactive terminal.